**Why ask for an SBOM from MCP server publishers? Feels like paperwork.**

It pays off during a vulnerability incident. An SBOM, or software bill of materials, lists the components a piece of software is built from. Sometimes the flaw is not in a local Model Context Protocol (MCP) server's own code but in the SDK inside it, and the organization must answer "which of our machines run something built on the affected SDK version." With SBOMs for your local MCP servers, that answer takes minutes instead of days. An SBOM is also one of the criteria a new server should meet to join an organization's allowlist, together with an identifiable publisher, readable source and provenance metadata.